**Glossary: terms met while publishing a Linked billing app**

These entries cover Linked billing, a beta feature of Claude Platform OAuth on the Claude API, in which customers link their organizations to an app that bills requests to them.

**Homepage.** The address whose domain counts as the app's domain. Before publishing, it has to be set and has to be on a domain of your own, since a hosting service's shared domain is ineligible. You also need the ability to edit that domain's DNS records, unless your organization proved the domain earlier.

**Proven.** What the Claude Console displays once a domain is verified. You add the TXT record that the Console supplies to your DNS, then click **Check**. If an edit to a live app names several domains, you prove them singly, advancing with **Next domain** or **Continue**.

**Submit for review.** A button clicked two times. The first click is on the app's page and requires all tabs to be saved. The second ends the dialog box, which can show **Prove your domain**, **Include your connectors**, and a terms checkbox along the way.

**Linked Billing Terms.** The dialog's label for the Linked Billing Beta Terms.

**In review.** The status from submission until Anthropic decides. An organization with invoiced billing skips the review.

**Active.** The status after approval. **Who can link** becomes **Any Claude user**, and the **Test users** list disappears from view, though those users remain connected.

**Not approved.** The status after a rejection. Publishing again on your own isn't possible. Test users, the people you named as allowed to link before launch, keep their connections, and you can go on adding and removing them, as during the review.